Devon, a warehouse shift supervisor, has been sketching the returns process on a whiteboard and redrawing it whenever a step confuses him. He once heard that Claude can't make pictures, so he never thought to ask it for help.

What he heard applies to photos and illustrations: Claude doesn't produce those as an image-generation tool would. A process drawing is a different matter, because Claude can build diagrams, charts, and interactive visuals directly in the conversation.

Devon can open Claude on the web or in the desktop app, list the steps of the returns process, and ask for a diagram of them. The result appears in the chat itself. The feature, called custom visuals in chat, is in beta on Claude web and desktop.